**Compaction in Managed Agents traces: where are model name and tokens recorded?**

Look at the spans for the compaction's model requests. On December 16, 2026, API tracing on the Claude Platform started covering compactions in Claude Managed Agents sessions. With that change, a compaction's model and token usage were placed on the spans for the model requests that it made.

Queries that read those values from the compaction span, `anthropic.compaction`, needed updating. If you have an alert, report, or saved search built that way, point it at the model request spans.